# Environment, agent, session: how the three objects fit together

Three objects appear in a first Claude Managed Agents program, and the Anthropic TypeScript SDK creates each through a method under `client.beta`. The session is the one that refers to the other two.

An **environment** has a name and a configuration for its type and networking. The call below creates a cloud environment with limited networking that allows package managers and MCP servers. Its ID carries the prefix `env_`.

```typescript
const environment = await client.beta.environments.create({
  name: "my-dev-env",
  config: {
    type: "cloud",
    networking: { type: "limited", allow_package_managers: true, allow_mcp_servers: true },
  },
});
```

An **agent** is where `model`, `system` and `tools` are set. It comes from `client.beta.agents.create()`, and it has to exist before any session can use it. That ordering makes `agents.create()` the required first step.

A **session** joins an existing agent to an environment. Given an `agent` returned earlier by `agents.create()`, the call is:

```typescript
const session = await client.beta.sessions.create({
  agent: { type: "agent", id: agent.id, version: agent.version },
  environment_id: environment.id,
  async_tools: { type: "enabled" },
});
console.log(session.id, session.status);
```

The returned object exposes `id` and `status`. Notice that the request has no `model`, `system` or `tools` field of its own, because those come from the agent.

The session's `agent` field can take several forms:

| Form | What is passed |
|---|---|
| Bare ID | `agent: agent.id` |
| Reference with version | `agent: { type: "agent", id: agent.id, version: agent.version }` |
| `agent_with_overrides` | Replacement `model`, `system` or `tools` values for this session |

Overrides supplied through `agent_with_overrides` apply to that one session only.